# Memo to Developers: What Changes in Claude Desktop's Code Tab

Our managed settings for Claude Code in Claude Desktop now include the keys below. Managed settings override project and user settings, so edits in those files won't undo them.

```json
{
  "permissions": {
    "disableBypassPermissionsMode": "disable"
  },
  "browserExternalPageTools": "disabled"
}
```

**Bypass permissions mode can't be enabled.** That follows from `permissions.disableBypassPermissionsMode` being `"disable"`.

**Auto mode is still offered.** We did not set `disableAutoMode`. Giving it the value `"disable"`, at the top level or under `permissions`, would make Auto unavailable in the mode selector. The separate `autoMode` key lets administrators customize what the auto mode classifier trusts and blocks for the whole organization.

**Claude won't read or act on external pages in the Browser pane.** You can open external sites yourself, and previews of your local dev server in the Code tab work as before. Cowork and chat are stricter under the same key: Claude can't use its tools on pages in the built-in browser there, even localhost ones. The spelling differs between keys, with `"disabled"` for this one and `"disable"` for the permission modes.

**A starting model is coming next.** We plan to add the `model` key, which sets a starting model ID for new local sessions. The `env` key in managed settings is not an alternative, because it can't choose a provider or the session's model in Desktop's local, SSH, WSL and Cowork sessions.